A two-line message in Ingrid's transcript archive is flagged as shortened, which puzzles her because it is nowhere near any size limit. She looks for a setting that would fetch the rest.

In messages from the Claude Compliance API endpoint `GET /v1/compliance/apps/sessions/local/{local_session_id}/messages`, a `text` block's `truncated` field is true in four cases:

- The text hit the server's fixed per-string bound of approximately 1 MiB.
- Ancillary content that the block carried, such as citations, was omitted.
- The block stands in for a non-text block whose content is not shown.
- The block is an explanatory marker that the server inserted, with its text in square brackets, for example before client-asserted history.

Ingrid's short message falls under one of the last three. For text that really is too long, no request parameter raises the per-string bound.